**Who processes the data, and under which retention rules**

Claude Models on Google Cloud (Anthropic managed) is the Claude API, operated by Anthropic and reached through a Google Cloud project. Google Cloud takes care of access and billing. The role of data processor, however, belongs to Anthropic. Processing is also not confined to Google's infrastructure: certain supporting services handle data outside Google Cloud, and Anthropic's trust and safety systems are one example.

Retention follows the policy of the Claude API, and the policy's model-specific requirements come with it. Those requirements matter most for zero data retention, abbreviated ZDR. An organization that holds a ZDR arrangement can't assume that it extends to the whole model lineup. A group called Covered Models, which includes Claude Opus 5.6, requires data to be retained for 30 days. The exception is an organization that qualifies to use those models under ZDR.

Two questions therefore go to the same person, the Anthropic account representative:

1. Can this organization have a ZDR arrangement on Claude Models on Google Cloud (Anthropic managed)? The request is made through the representative.
2. Does the organization qualify to use Covered Models under ZDR? The representative answers this as well.

When the answer to the second question is no, a workload that needs ZDR has two paths. It can stay on a model that doesn't carry the 30-day requirement, or the team can look at the other ways to use a Covered Model.